**Q: Why would anyone build a Claude Code hook that's only active some of the time?**

The plugin-dev plugin's hook-development skill calls these temporarily active hooks: hooks that activate conditionally by checking for a flag file or a configuration value. It lists four use cases:

- Enabling strict validation only when needed
- Temporary debugging hooks
- Project-specific hook behavior
- Feature flags for hooks

If you ship a hook like this in a plugin, the skill recommends documenting the activation mechanism in the plugin README, so that users know how to enable or disable it. For a flag-file hook, that means telling them which file turns it on, such as `.enable-strict-validation` in the project root.